**A site that suits its subject**

A historian publishes a newsletter on maritime disasters for a devoted, bookish audience. Her beehiiv website looks generic to her, and she would like it to reflect the topic. She also wants a say in the colours and lettering.

The item for this in the Beehiiv plugin, listed in the Claude marketplace, is `design-website`. It gives a beehiiv website a distinctive look that fits the newsletter's subject, audience and voice. The look comes from a palette and type plan, that is, a plan of colours and typography, which the publisher reviews. It is applied to the draft.

The historian adds the plugin to Claude and asks for a new look for her site. Reviewing the palette and type plan is her chance to judge the colours and lettering against her subject and readers.